A controls technician sees a temperature spike in the sensor log at 02:10 and a failed measurement stamped 02:15. She suspects, however, that one system records UTC and the other records plant local time.

The root-cause-capa skill in the Claude for Manufacturing plugin treats this question first. It tells Claude to assemble the evidence window and verify time alignment before running the pattern checks. Systems record time differently: some in plant local, some in UTC, some with no zone at all. Claude reads the per-source clocks and measured skew from the `## Plant context` block, then confirms them against an event visible in two systems.

If alignment cannot be verified, the skill refuses to correlate across those systems and says which conclusions still survive. Clustering by material lot, for instance, does not depend on the clocks, so it can still be reported.